**What's wrong with this after upgrading `anthropic` to 1.x? The base class is already the new library.**

```python
import httpx
import httpx2

class TracingTransport(httpx2.BaseTransport):
    def __init__(self):
        self._inner = httpx.HTTPTransport()
```

The problem is the last line. A transport is the object that sends a request and returns the response, and this wrapper delegates that work to `self._inner`, which still comes from old `httpx`. The `anthropic` Python SDK 1.x is built on `httpx2`, the maintained fork of `httpx`, and a wrapper left delegating to an old-`httpx` transport hands the SDK `httpx.Response` objects. Changing the base class alone does not fix that. Switch the inner transport too:

```python
import httpx2

class TracingTransport(httpx2.BaseTransport):
    def __init__(self):
        self._inner = httpx2.HTTPTransport()
```